An engineering manager at a software startup is weighing a change of AI vendor a few months before a release. She wonders what another company looked at before making such a move, and whether its schedule slipped.

Anthropic's case study on Otter, the AI Meeting Assistant, describes one such change. Otter had been using another large language model provider and decided to switch to Claude. The decision followed a careful evaluation on three criteria: performance, cost and security.

On timing, the case study acknowledges that switching platforms involved logistics, and reports that Otter completed the integration without delaying its launch. The manager can take from this one company's list of criteria and one reported outcome, in which the move to Claude and the planned launch both went ahead.